Ravi wrote refactoring instructions for Claude Code that say "run the linter now" as step three. He wants linting after every edit in a long task. Midway through a session he changed the file and expected the next reply to reflect the new text.

When a Claude Code skill is invoked, its rendered `SKILL.md` content enters the conversation as a single message and stays there across later turns. Claude Code doesn't re-read the file on those later turns. Guidance meant for a whole task should therefore be a standing instruction, such as "after every edit, run the linter", instead of a one-time step. The persistence covers the instructions only. It doesn't extend to the skill's `allowed-tools` grant, the frontmatter field that lets Claude use listed tools without prompting Ravi for approval.